**Comparing the pause error families in the Anthropic Terraform provider**

The `anthropic_beta_deployments` data source of the Anthropic Terraform provider (public beta) lists Claude Managed Agents deployments. For a paused deployment, the path `items.paused_reason.error.error` holds the failed run's error and has 14 read-only attributes, one per error type. Ten of the names fall into two groups of five by suffix.

| Name prefix | Ends in `_archived_error` | Ends in `_not_found_error` |
|---|---|---|
| `agent` | `agent_archived_error` | none |
| `environment` | `environment_archived_error` | `environment_not_found_error` |
| `file` | none | `file_not_found_error` |
| `memory_store` | `memory_store_archived_error` | none |
| `session_resource` | none | `session_resource_not_found_error` |
| `skill` | none | `skill_not_found_error` |
| `vault` | `vault_archived_error` | `vault_not_found_error` |
| `workspace` | `workspace_archived_error` | none |

Only two prefixes, `environment` and `vault`, appear in both columns. The prefixes `agent`, `memory_store` and `workspace` have an archived error with no matching not-found error. The reverse holds for `file`, `session_resource` and `skill`, which have a not-found error with no matching archived error.

Four error types belong to neither family: `mcp_egress_blocked_error`, `organization_disabled_error`, `self_hosted_resources_unsupported_error` and `unknown_error`. Five archived errors, five not-found errors and these four account for all 14 attributes.

As an example of a complete path, the archived error for a vault is at `items.paused_reason.error.error.vault_archived_error`, and the not-found error for a vault is at `items.paused_reason.error.error.vault_not_found_error`.